Comments from the people an aid program serves pile up faster than a feedback officer can read them, and he asks whether any large NGOs plan to analyze such material together with AI. The Impact Alliance has a workstream for this. The alliance is a collaborative effort of three NGOs, Prosper Global, Save the Children, and CARE, to work in a more connected, efficient, and locally led way. Nayid Orozco, AI Solutions and Delivery Manager at Prosper Global, told Anthropic that the group has a CommunityInsights Engine workstream, where community feedback will be analyzed using Claude. Orozco described the analysis in the future tense, as part of work that is taking shape. Orozco also said the workstream points to where this can go beyond Prosper Global alone.